The `OkHttpClient` class inside `anthropic-java-client-okhttp` is the starting point for customizing how the Anthropic Java SDK uses OkHttp. Try the SDK's network options first, before replacing the default client. If a customized client is still needed, the procedure has three steps:

1. Change the dependency from `anthropic-java` to `anthropic-java-core`.
2. Copy that `OkHttpClient` class into the application's code and modify it there.
3. Construct `AnthropicClientImpl` or `AnthropicClientAsyncImpl` with the modified client.